**Update Compliance Settings with an unchanged value**

`POST /v1/organizations/compliance_settings`, the Update Compliance Settings endpoint of the Claude API, accepts a request in which `state` equals the value that the organization already has. Such a request succeeds and leaves the Compliance Settings resource unchanged. For example, sending `{"state": {"type": "enabled"}}` for an organization whose Compliance API is already enabled completes successfully and modifies nothing.